**Q: So I've got a small bug fix ready for the Anthropic PHP SDK, and I'd love to get it through on the first try. What do reviewers look for around tests and duplicated code?**

REVIEW.md in anthropics/anthropic-sdk-php names three things in this area to report as Important. One is a fix made to a single copy of logic that exists more than once, so look for the other copies. Another is a behavior change with no test that fails before the change and passes after it.

The third concerns hand-written lists of fields, variants or names that generated code also carries. Where a missed member would cause a bug, such a list is flagged if it has no tripwire test, meaning a test that catches the missed member.